After a fix job in the Claude Security plugin for Claude Code, a user needs something to apply, something to read about each finding, an overview and a form that tools can parse. Those needs are met by four file types: a patch (`F<n>.patch`), a per-finding note (`F<n>.md`), a single-page index (`PATCHES.md`) and a file with one record for each selected finding (`patches.jsonl`). The script that produces them is `patch_artifacts.py`, and their location is `<report dir>/patches/`.